Imagine a product-description generator built on Claude whose output reads well but whose response time and bill both exceed the team's targets. The team could spend days trimming instructions, yet an easier route may exist, because latency and cost can sometimes be improved more simply by picking another model. Cases like this one mark a limit of prompt engineering. Some success criteria and some failing evals, meaning tests run against those criteria, are better addressed by a change other than rewriting the prompt.